A consultant builds customer-support chatbots for two retail clients, each with its own AWS account and its own organization on Claude Platform on AWS, Anthropic's Claude platform accessed through AWS. After checking token usage for the first client in the Claude Console, she searches the menus for a way to flip over to the second client and finds nothing.

The control is missing because the Claude Console does not support organization switching for Claude Platform on AWS. Access to the Claude Console is federated through AWS IAM, so the way into another organization runs through AWS too. She signs out of the Claude Console, then authenticates again through the AWS Console using the IAM role for the second client's AWS account. That sign-in scopes the Claude Console to the second client's organization.